The Messages API lets a user message contain `search_result` blocks directly, which suits content that was fetched or cached before the call to Claude. A block placed there looks like this:

```json
{
  "type": "search_result",
  "source": "https://docs.company.com/guide",
  "title": "User Guide",
  "content": [{ "type": "text", "text": "Important documentation..." }],
  "citations": { "enabled": true }
}
```

Claude's Managed Agents has no such option, since it doesn't accept these blocks in `user.message` events and takes them only in tool results.